**Are long turns and the Message Batches API compatible?**

*We generate very long reports with Claude overnight, all in batches. A colleague says Resumable Messages is for live calls only, so batch jobs can never be continued. True?*

Your colleague is mistaken. Resumable Messages, a beta feature enabled with the `resumption-2026-10-08` header, works in Message Batches. An individual request that enables it can pause before Claude finishes its turn, while the batch as a whole doesn't pause. You carry the paused turn forward in a later batch:

1. When the batch ends, check the results for requests that paused and collect their resumption tokens.
2. Create a new batch that sends those tokens back.
3. Repeat both steps until each turn ends.

A single report may therefore take several batches.